**Q: In VS Code, Claude Code just silently declines when an MCP server asks for input that the panel can't display, right? I've been warning my team about it.**

That was the earlier behavior. Claude Code 2.1.333 (November 30, 2026) added a notice in VS Code when an MCP server asks for input that the panel cannot show, a request that had been declined silently.

The release added two other VS Code notes. One appears in the conversation when a fallback model answers. The other appears in the diff tab and in the permission prompt when Claude writes over a file that the editor can't show.